A data engineer notices that cache write tokens jumped midway through his Claude Code session, and he cannot tell what he did to cause it.

The `Prompt cache (main)` line in the Session block of `/usage` (Claude Code v2.1.251 or later) counts misses: requests that re-processed content the prompt cache already held. It gives the time of the last miss and the number of tokens those requests wrote back to the cache:

```text
2 misses (last 6m 10s ago, 310.2k tokens re-cached)
```

He can match that time against what he was doing about six minutes earlier. In v2.1.260 or later, the line also names a likely cause for the last miss, for example `likely cause: tool definitions changed`. This text appears only when Claude Code can identify a cause, so it may be absent. The line covers the main conversation, not subagents.